**Fields present on every Salesforce sObject**

`Id`, `CreatedDate`, `CreatedById`, `LastModifiedDate`, `LastModifiedById`, `SystemModstamp` and `IsDeleted` are the seven fields that every sObject has, according to the salesforce-api skill reference in the claude-tag-plugins repository. An sObject is a Salesforce object type such as `Account`, `Contact` or `Case`. The `IsDeleted` field matters for queries, because `GET /queryAll` includes soft-deleted records (`IsDeleted=true`) as well as archived ones.